Late one evening, a maintainer called Oona reads a report that the newest release of her Model Context Protocol (MCP) SDK cannot exchange messages at all. She needs a way to flag it above everything else in the tracker.

The priority label for this, under the MCP SDK tier rules, is `P0`. It means critical: core functionality failures or high-severity security issues. Applying it has a measurable effect, because a "critical bug" in the tier requirements is a `P0` issue, and critical bug resolution time runs from the `P0` label to the issue's close. A Tier 1 (fully supported) SDK must resolve it within 7 days, a Tier 2 SDK within two weeks, and a Tier 3 (experimental) SDK has no requirement. Oona labels the issue `P0` and starts on the fix.